Claude Platform on AWS makes interleaved thinking (thinking between tool calls) available in the Messages API and in Managed Agents, with one shared model list:

- Claude Fable 5.2, Fable 5.1 and Fable 5
- Claude Opus 5.6, 5.5, 5, 4.8, 4.7 and 4.6
- Claude Sonnet 5.6, 5.5, 5 and 4.6
- Claude Haiku 5.5

No Mythos model is on that list. Claude Opus 4.5 and Claude Haiku 4.5 are supported in beta on the Messages API, and only with the deprecated extended thinking.